**Memory tool: cross-conversation learning**

The memory tool (`memory_20250818`), introduced with the Claude 4 models, gives Claude a file-based store under the `/memories` directory. Its implementation is client-side, so the developer's application controls it. Files in `/memories` persist when a completely new conversation starts with a fresh `messages` list. This enables cross-conversation learning: a pattern saved in one conversation can be read and applied in a later one. In a Claude Cookbook tutorial from May 22, 2025, Claude Sonnet 4.6 wrote `/memories/review.md` during one code review and found the file again in the next conversation.